Supervision is the frame used for escalation when the user works in legal aid or a clinic: setup asks who the supervisor is and at what point a matter moves up to the supervising attorney, as part of the interview's Part 4. A government attorney gets an adapted question, about which person within the agency or office holds approval beyond that attorney's own authority. Both branches appear in the `cold-start-interview` skill of Anthropic's ai-governance-legal plugin, kept in the claude-for-legal GitHub repository.